Reviewing, verifying and deciding stay with a lawyer, while the software handles reading the documents, applying the user's playbook, spotting the issues and drafting the memo. Because of that split, each deliverable counts as a cited, flagged and gated draft awaiting attorney review and is never a legal conclusion. This is the working arrangement that Anthropic describes in the README for the IP Counsel Plugin, named `ip-legal` in the claude-for-legal GitHub repository.